**`/usage`, `/context` and the status line in Claude Code**

`/usage` is the Claude Code command for checking current token usage. For a continuous display instead of an on-demand check, the status line can be configured to show token usage. `/context` answers a different question: it shows what is consuming space in the context. Both commands are run at the Claude Code prompt:

```text
/usage
/context
```